**Claude Tag in a channel shared with an unpaired workspace**

Claude Tag can reply in a Slack Enterprise Grid channel shared between a workspace paired to your Claude organization and an unpaired workspace, meaning one not paired to any Claude organization. Two conditions apply: the app is installed for the entire Slack organization, and the enable switch at the top of the **General** tab on your organization's **Slack** page is on. Claude then uses the access and settings on that **Slack** page, and your organization is billed for the work.